Repeated failures of an organization's Inference hooks endpoint pause calls to it, and any prompt due for inspection is then treated as having received no verdict. The Compliance API shows this state in the `inference_hooks_configuration` value from `GET /v1/compliance/organizations/{organization_id}/settings`, where `circuit_breaker_tripped` reads true. A second flag, which tells whether verdicts are requested from the endpoint, reads false in that state. That flag is `enabled`, and prompt inspection needs both it and `validate_prompts` to be true.